**Q: I lead a platform team. We've written verification rules for Claude into our instructions, but I'd like them guaranteed across the organization. How is that done?**

Use hooks, which are automated controls on the agent's actions. In Claude Academy's AI-native SDLC playbook, the feedback loop is Claude checking its own work with tests, a build, or a screenshot diff, and two controls around it are enforced:

- Verification happens before a task is reported done.
- The agent is blocked from editing test files during a fix.

Where an organization wants these guaranteed, it implements both as hooks. The first makes sure the check is run, and the second keeps the agent from weakening that check while it fixes the code.